A screenplay-coverage app written in Java sends whole scripts to Claude and keeps prompts and replies in its traces. The developer would like each trace record to hold less text than it does now, and he has started drafting code to trim it himself.

The Anthropic SDK already has a setting for this. Its OpenTelemetry option `traces.max_content_bytes` changes the content limit of each span, a span being one trace record. The default limit is 0.75 MB.

In Java the option is `traces.maxContentBytes`, the same spelling that TypeScript and PHP use. C# calls it `Traces.MaxContentBytes`, Go has `option.WithOpenTelemetryTracesMaxContentBytes()`, and Rust has `Traces::max_content_bytes()`. He could also set the environment variable `ANTHROPIC_OPEN_TELEMETRY_TRACES_MAX_CONTENT_BYTES`. If he passes `openTelemetry` to the client and omits this key, though, the variable is ignored and 0.75 MB applies.